**Where to put work that belongs to no team channel**

Some work doesn't fit any one team's Slack channel: a question you haven't fully formed, a digest only you will read, a commitment you made and want to keep track of. Claude Tag (Claude in Slack, addressed as `@Claude`) handles this through a channel of your own, with just you and Claude in it. Having two members changes nothing about how it operates, because Claude works there as it would in any other Slack channel.